A permissions-overview page for a shipping agency must list Claude roles, groups, and who belongs to each, plus details of a few files. The developer finds no `last_id` in the responses and cannot see how to get beyond the first batch.

These Compliance API endpoints use page tokens instead of cursors. That covers organizations, projects, project attachments, users, roles, role permissions, groups, and group members. Each response returns `next_page`; send that value unchanged as the `page` parameter of the following request, and stop when `has_more` is `false`. The `after_id` and `before_id` cursors belong to activities, chats, and chat messages.

Sort order for the page-token family differs by endpoint, so the overview should not assume newest first. Files need no loop at all, because they are not paginated and are retrieved individually by ID.